**Q: So my support agent from the Agent SDK workshop runs with no errors at all, which is great, but its answers are honestly pretty weak. My system prompt just says "Be helpful". What should I change?**

Make the system prompt more specific. That is the general advice in Anthropic's anthropics/agent-sdk-workshop repository for an agent that works but produces poor output. "Be helpful" is too vague. An actionable prompt spells out the steps and their order:

```
When given a ticket, first look up the customer, then search the KB, then draft a response
```

KB here stands for knowledge base. This version names three concrete actions for each ticket. For ideas that fit your particular exercise, each workshop breakout also comes with its own "What to tinker with" suggestions.